**How to find an element and right-click it with the browser toolset**

The `right_click` tool in the Claude Messages API's browser toolset (input type `BrowserRightClickInput`) can be aimed in two ways: at a viewport coordinate, or at an element by reference. These steps follow the reference route.

1. **Read the page.** A `read_page` call returns a structured accessibility tree in which elements are marked with references like [ref_7]. None of its four inputs (`depth`, `filter`, `ref`, `tab_id`) is required, and null is accepted for each. Without `ref` the read starts at the page root, and without `tab_id` it acts on the active tab.

2. **Narrow the read if it is too large.** `read_page` output has a cap of 50,000 characters. Past that limit, repeat the read with a smaller `depth`, or set `ref` to read one subtree. This input reads only the subtree rooted at an element found earlier:

```json
{
  "ref": "ref_7"
}
```

3. **Pick the reference.** Locate the wanted element in the returned tree and note its reference, which can serve as the target of a later action.

4. **Right-click.** Call `right_click` on that element by its reference. A reference is scoped to the tab that produced it and becomes stale after navigation or a major re-render.